An Agent Skill is the better home for guidance that Claude needs again and again. Domain workflows, context and best practices go into the Skill one time, and the Skill then loads on demand, so nobody has to restate them in each conversation. A prompt serves a different purpose. It is an instruction at the level of a single conversation, suited to a task that comes up once. Skills are reusable, filesystem-based resources, while prompts are not meant for that reuse.